`egress.gateway` is the block of a sandbox values file that names the server's two Kubernetes Services for the egress gateway. For a self-hosted Claude Managed Agents deployment first installed at 0.15.0 or earlier, every sandbox values file with `egress.mode: gateway` must fill it in, or `helm upgrade` fails. When the server values file has `earlierNames: true`, add:

```yaml
egress:
  gateway:
    serverService: cma-onprem
    serverEgressService: cma-onprem-egress
```

When it has `earlierNames: false`, the two values are `cma-server` and `cma-server-egress`.